**Update a Vault on Google Cloud (Anthropic managed)**

On Google Cloud (Anthropic managed), Claude's Update a Vault endpoint sits under `claude.googleapis.com`, on a path that includes the project, the `global` location and the workspace ID before `/invoke/v1/vaults/$VAULT_ID`. It belongs to the Managed Agents beta and changes a vault, the store of credentials that agents use in sessions. The curl example takes its bearer token from `gcloud`.

```bash
curl https://claude.googleapis.com/v1/projects/$ANTHROPIC_GOOGLE_CLOUD_PROJECT/locations/global/workspaces/$ANTHROPIC_GOOGLE_CLOUD_WORKSPACE_ID/invoke/v1/vaults/$VAULT_ID \
    -H 'Content-Type: application/json' \
    -H 'anthropic-version: 2026-10-21' \
    -H 'anthropic-beta: managed-agents-2026-04-01' \
    -H "Authorization: Bearer $(gcloud auth application-default print-access-token)" \
    -d '{
          "display_name": "Example vault",
          "metadata": {
            "environment": "production"
          }
        }'
```